**Decision guide: does the DeepIP connector cover your research question?**

The DeepIP connector lets Claude search and retrieve patent and IP-legal material. The cases below match common questions to the coverage that DeepIP's listing in the Claude marketplace states.

**You need prior art or a specific patent.** This is covered. Claude can run a keyword prior-art search, search patents and pull the details of a given patent. Assignees are searchable as well.

**You need a prosecution record.** The connector looks up prosecution file histories from the United States Patent and Trademark Office (USPTO), along with cited prior art.

**Your question concerns decisions of boards or courts.** Claude can search USPTO PTAB (Patent Trial and Appeal Board) decisions and case law. German federal case law, which the listing calls German RIS, is part of that coverage.

**The relevant technical material is not a patent.** Two categories apply here: non-patent literature and telecom standards documents. Both can be searched through DeepIP.

**You want an office's examination guidance.** Examination guidelines and manuals from intellectual property offices are included. The ones named are the MPEP (Manual of Patent Examining Procedure), the EPO (European Patent Office) Guidelines and UKIPO material from the United Kingdom's office.

**You want more detail on the product or on privacy.** The listing points to https://docs.deepip.ai/ for DeepIP's product documentation and to https://www.deepip.ai/privacy-policy for its privacy policy.